A computer science student building a Linux meeting client for a capstone project has the pieces written but isn't sure which call should come first: logging in, joining, or wiring up the code that reacts to what happens.

For Zoom's Meeting SDK on Linux, the Zoom plugin's preflight runbook in Anthropic's `knowledge-work-plugins` GitHub repository gives the lifecycle order:

1. Initialize the SDK and register event handlers.
2. Authenticate the SDK session or token.
3. Join or start the meeting or webinar with role-appropriate credentials.
4. Handle in-meeting events and network or media state updates.

Event handlers, the functions that respond to SDK events, are registered in the first step along with initialization, before authentication. Joining or starting comes only after authentication, and the credentials used in that step must suit the role being taken. The runbook is meant to be checked before deep debugging.